**Passing extra context to the model from a Claude Code hook**

A hook author who wanted to send more context to the model from the `PreToolUse` event gained support for it on January 16, 2026. Claude Code 2.1.9 was the release that allowed this. The hook supplied the context by returning it, and the name for what it returned was `additionalContext`.